**Can I confirm a freshly deployed Claude Enterprise MCP tunnel on Docker Compose by myself, or does someone else need to be involved?**

Verification takes action on both ends. In claude.ai, a member of your organization makes a real tool call through the tunnel's connector, the custom connector that points at your MCP server. On the Linux host, you as the engineer then read the log of `mcp-proxy`, the proxy service in the tunnel stack, to see what your MCP server returned. Arrange the timing together, because the log check has to happen within 2 minutes of the call. A healthy connection log from the tunnel client isn't a substitute: only the tool call proves that the domain and the certificate are correct.